The Activity Feed of the Compliance API records every range that a request adds to or removes from a Claude organization's IP allowlist, which makes it the place to watch writes made through the beta IP allowlist endpoints of the Admin API. It's available if you set up the Compliance API. A Claude Console organization that lacks it has no record of who changed the list. Because a write can block the very system that reads the feed, set an alert for when that system receives a 403.